**I assumed the `storage` field in the data controls response was just an on/off flag. Does it say anything about buckets?**

It is an object with more in it than a flag. `storage` is the customer-owned storage control, and in the example response from the Claude API's beta Update Google-Managed Project Data Controls endpoint it shows a `type` of `"disabled"` together with a `retired_buckets` array:

```json
"storage": {
  "retired_buckets": [
    {
      "bucket_name": "bucket_name",
      "expires_at": "2019-12-27T18:11:19.117Z",
      "project_number": "project_number",
      "region": "us"
    }
  ],
  "type": "disabled"
}
```

Every entry in `retired_buckets` lists four fields: `bucket_name`, `expires_at`, `project_number` and `region`, where the region is a code such as `"us"`. The values `"bucket_name"` and `"project_number"` above are placeholders.